Swapping in new trail reports makes a hiking-route planner reprocess its entire prompt, including tool definitions and instructions that nobody touched. The planner calls several tools, retrieves large guide documents and holds hour-long chats.

Multiple cache breakpoints, part of prompt caching on the Claude Messages API, divide such a prompt into separately cached segments. The developer adds `"cache_control": {"type": "ephemeral"}` to four places: the last tool definition, the instructions block, the retrieved-documents (RAG context) block and the final user message. A change invalidates its own segment and everything after it, so new trail reports leave the tools and instructions segments reusable.

The pattern works well for RAG applications with large document contexts, agent systems that use multiple tools, long-running conversations that must maintain context, and applications that optimize different prompt parts independently. The planner fits all four descriptions.